**How does the platform decide which stored token goes to which MCP server? By the credential's display name?**

The match is made on the URL. Claude Managed Agents (beta) keys each MCP credential in a vault by `mcp_server_url`, and the token is injected when the agent connects to a server at that URL during a session.

When no credential matches, the connection is still attempted, only unauthenticated. If the server requires authentication, that attempt errors. An authentication error from an MCP server is therefore a reason to compare the URL that the agent connects to with the `mcp_server_url` on the credential. The field is locked after creation, so a wrong value is fixed by archiving the credential and creating a new one.